You might want Claude Code to put your own wording on commits while adding no attribution to pull requests and no session link. One settings.json entry covers all three goals: `{"attribution": {"commit": "Generated with AI\n\nCo-Authored-By: AI <ai@example.com>", "pr": "", "sessionUrl": false}}`. The custom string goes in `commit`, the empty string in `pr` takes away the pull request text, and the link is controlled by `sessionUrl`. All three are sub-keys of `attribution`.